Amara teaches a programming course and ships a Claude Code plugin to her teaching assistants. One helper can only write tests, but it keeps appearing when an assistant wants confusing code cleaned up.

This is the problem that the plugin-dev agent triggering guide, in the anthropics/claude-plugins-official repository, calls triggering in the wrong scenarios. It gives a single check: whether the scenarios in the agent body match the agent's actual capabilities. Those scenarios are the prose bullets under the body's "When to invoke" heading, each describing a situation and what the agent should do in it.

The fix is to rewrite the scenarios to match what the agent actually does. Amara reads each bullet against the helper's real work, finds wording that promises general code improvement, and rewrites it to describe requests for tests.